**Q: Can my MCP server run on port 8443 on a private network and still take Claude Managed Agents workload authorization grants?**

No, that setup misses two conditions. To accept workload authorization grants, the beta JWTs that let agents in Claude Managed Agents get access tokens under their own identity, the MCP server has to meet three requirements:

1. It implements MCP authorization (`https://modelcontextprotocol.io/specification/2025-11-25/basic/authorization`).
2. Its transport is streamable HTTP.
3. It is reachable at a public `https` URL on the default port.

Your server is neither public nor on the default port, so give it a public `https` address with the default port before testing. Confirm the transport at the same time, since streamable HTTP is required.